**Troubleshooting: a Claude API application is usually fine, but some tasks take far too long**

*Symptom.* Most tasks finish in an acceptable time, yet users report that a few drag on. These slow outliers are called the slow tail.

*Common mistake.* Teams often apply a change aimed at the typical wait and expect the outliers to improve with it. The levers that move the typical wait differ from those that move the tail, so the first job is diagnosis: establish why the slow tasks are slow.

*Where to look, in order of cost.* Three sources show where time goes. Start with the application's timing logs, which are unbilled. Continue with the application's code, which is unbilled as well. Turn last to a timed baseline run of the current setup, which makes real API calls, is billed, and needs approval first.

*Using the logs.* Per-call timestamps together with each response's `usage` object, totaled per task, provide measured numbers with no additional API spend. Pick out the slowest tasks and compare them with ordinary ones.

*Check for mixed traffic.* If the application has both an interactive path and something like a nightly job, separate them before drawing conclusions. Each kind of traffic needs its own profile, ranking and report, because a blended figure misleads.

*If there are no logs.* Add timing code to the eval's runner, the harness that runs the project's quality test tasks. For an application with no logging of its own, the timing code can go behind a flag.